A status bot at an online chess-coaching business should post a morning count of cases raised by automated safety monitoring on Claude Platform on AWS. It has no reason to read what users wrote, and it should never wrap up a case by accident.

The Safety Cases API splits these abilities across separate IAM actions, so the bot can be kept narrow. Reading the prompts and responses of flagged messages is authorized by one action only, `RevealAccountComplianceReviewItem` (`GET /v1/compliance/review/items/{id}`). Responding to a Safety Case is authorized by `RespondToAccountComplianceReviewCase`, and a response closes the case.

The developer leaves both out and grants `aws-external-anthropic:RevealAccountComplianceReviewCases` with `Resource: "*"`. That covers `GET /v1/compliance/review/cases` and `GET /v1/compliance/review/cases/{id}`, which is enough to count cases without message content.